A systems integrator is connecting a publisher's Zoom webinars to an in-house library of past sessions. Out of habit she writes down the unsuffixed form of every permission, and then she cannot find that form for the archiving call.

The granular scopes reference in the Zoom plugin, which lives in Anthropic's knowledge-work-plugins repository, lists none. Granular scopes are OAuth permission strings given per Zoom API endpoint, and most webinar endpoints have a base scope plus `:admin` and `:master` variants. According to the reference, "Get a webinar's archive token for local archiving" has a single entry:

```
webinar:read:local_archiving_token:admin
```

No base variant and no `:master` variant appear for it. The similarly named endpoint for a local recording join token differs, because it lists both `webinar:read:local_recording_token` and its `:admin` form. She corrects her list to the `:admin` string.